**Finding the step where an MCP connection broke**

Jonas operates an MCP server for a property-management firm. A stored login fails its check, and he wants to know which request to his server went wrong before he starts searching logs.

The Claude API beta endpoint `mcp_oauth_validate` live-probes an MCP OAuth credential in a vault, and its response has a field for this question. `mcp_probe` holds the details of the probe step that failed, and `mcp_probe.method` names the MCP method involved, for example `initialize` or `tools/list`. Jonas reads that value and looks for the matching request on his server.

A `null` in `mcp_probe` has two meanings: the probe succeeded, or there was no access token to test. Jonas therefore reads the top-level `status` too. It is `"valid"` when the credential authenticated and `"invalid"` when no access token is stored.